Partway through an overnight grading job, Dev's script logs an error while reading the grader's reply. The question being graded was about prompt formatting.

A similar case appears in the Claude Cookbook guide "Retrieval augmented generation" from July 2024. Its end-to-end evaluation has a judge model return a verdict as XML, with `<explanation>` and `<is_correct>` inside `<content>`, and parsing that XML can fail. The recorded summary-indexing run, judged by Claude 3.5 Sonnet, logged:

```
ERROR:root:XML parsing error: mismatched tag: line 9, column 2
```

This happened on question 13 of 100, where the judge's explanation quoted literal `<thinking>` and `<answer>` tags. The evaluation did not stop; it logged the error and moved to the next question. Dev should look for quoted tags in the explanation text and let his loop continue past a failed parse in the same way.